A workshop instructor will have students host agent sessions on Cloudflare next week, and she needs a checklist of what to install and sign up for beforehand.

For the Cloudflare Containers demo in anthropics/claude-quickstarts, which runs each managed-agent session in its own container, the prerequisites are these:

- Node 20 or later.
- A Cloudflare account with Containers enabled.
- The `ant` CLI, version 2.0 or later.
- `jq`, which the setup and test steps use to read IDs out of `claude-lock.json`.
- Authentication with Anthropic, done one of two ways.

For that last item, each student either runs this command once:

```sh
ant auth login
```

or exports `ANTHROPIC_API_KEY` in their shell. Either one is enough, so the checklist can offer both as alternatives.